In early December 2026, a cloud administrator at a public utility district was asked which of Anthropic's models the staff could use right away in the government cloud and which one needed an application first. She had to sort three names into two groups.

Anthropic's announcement of November 30, 2026 drew the line. Claude Opus 5.5 and Claude Sonnet 5.5 were already generally available in AWS GovCloud (US) at that date. Claude Mythos 5.2 was handled differently: it was offered through Amazon Bedrock to eligible, verified U.S. public sector security teams, and getting it required an application and verification. The account owner or admin applied for the team through Anthropic's Cyber Verification Program. The administrator listed Claude Opus 5.5 and Claude Sonnet 5.5 as generally available and marked Claude Mythos 5.2 as dependent on verification.